The Datasite virtual data room is, according to the Datasite listing in the Claude marketplace, "the secure workspace where thousands of M&A deals are facilitated annually." M&A stands for mergers and acquisitions. That volume figure and the description of the workspace as secure are the listing's own claims. The Datasite plugin connects Claude to this data room.